# Decision guide: which fix restores a Claude Desktop policy on a device

When Claude Code managed settings replace your Claude Desktop policy and a limit goes missing, the right change depends on what supplies those managed settings on the device. Start with the warning that Claude Desktop writes to `main.log` in the logs directory and to the diagnostic report, because it names the missing limits, the session types affected, and the fix.

**The settings come from a file, a profile, the registry, or a server.** For a `managed-settings.json` file, a configuration profile, a registry policy, or server-managed settings, set `parentSettingsBehavior` to `"merge"`. Put it in every one of them that holds your Claude Code policy. Only the highest-priority one that the session uses is read for this key, so a value set only in a lower-priority place is not read.

**The settings come from a `policyHelper`.** Merging is not available here, because Claude Code never combines a helper's output with the values from Claude Desktop. Take the limits named in the Code session message or in the warning, and add them to what the helper returns. Consider the reach of that change first: whatever the helper returns also applies to Claude Code in the terminal and in IDEs on the same device.

**The helper already returns every limit, and the message persists.** Update to Claude Desktop 19.56994.0 or later. Versions before that report a replaced policy whenever a helper supplies the managed settings, and they do so in sessions over SSH and in WSL as well.

| What supplies the managed settings | Action |
|---|---|
| File, profile, registry policy, server-managed settings | Set `parentSettingsBehavior` to `"merge"` in each |
| `policyHelper` with limits missing | Return the missing limits from the helper |
| `policyHelper` with every limit, message still shown | Update to 19.56994.0 or later |